When a customer needs to move from a Zoom Virtual Agent bot into live support, the payload to listen for is `support_handoff`. Saving it to a backend allows it to be used for CRM (customer relationship management) or ticket enrichment, and the customer is routed into the live support workflow. The virtual-agent skill of the partner-built Zoom plugin for Claude, in the anthropics/knowledge-work-plugins repository, recommends these steps in its scenario called bot-to-agent escalation.